**Q: How does a subagent signal it's done in the Claude API orchestration-mode example, and what stops one that never does?**

Orchestration mode splits a task across parallel subagents, each given bash and a custom `report_findings` tool. Calling that tool is the intended finish. The Python loop serializes the call's input and returns it as the subagent's result:

```python
case "report_findings":
    report = json.dumps(block.input, indent=2)
    output, is_error = "Findings recorded.", False
```

After all tool blocks in the response are handled, `if report is not None: return report` exits without another API request.

A runaway worker is stopped by the loop bound, `for _ in range(MAX_SUBAGENT_TURNS)`. When those turns run out, the function returns the string `"(subagent hit the turn limit before finishing)"` as its result.